Some SPIRE deployments keep their OIDC Discovery Provider off the public internet, so Anthropic cannot pull signing keys from it. Those workloads can still federate with the Claude API if you supply the keys. Run something like `curl https://oidc-discovery.prod.example.com/keys` and place the contents of the `keys` array it returns in the federation issuer registration. Anthropic then makes no attempt to reach the `issuer_url` and merely checks it against each JWT-SVID token's `iss` claim. The setting that produces this is `"jwks": {"type": "inline", "keys": [...]}`, known as `inline` mode.